**Platform-stated details can be overwritten but not erased**

The facts that a platform declares about the entity behind a Claude API user profile are updated field by field. Sending a new value for one field overwrites the old one, while fields absent from the request keep what they had. Erasing is impossible after a value is set, and an attempt to send `null` is rejected. These rules govern the `external_user_details` parameter of Update User Profile, `POST /v1/user_profiles/{user_profile_id}`, which is unavailable under the legacy beta headers `user-profiles-2026-03-24` and `user-profiles-2026-08-18`.